**How a PreToolUse hook decides in Claude Code**

A hook is a user-defined handler that Claude Code runs automatically at a fixed point in a session. A `PreToolUse` hook runs on a tool call before it executes and can control whether that call proceeds. Other hooks report a verdict in a top-level `decision` field, but this one places its verdict inside a `hookSpecificOutput` object:

```json
{
  "hookSpecificOutput": {
    "hookEventName": "PreToolUse",
    "permissionDecision": "allow",
    "permissionDecisionReason": "My reason here",
    "updatedInput": {
      "field_to_modify": "new value"
    },
    "additionalContext": "Current environment: production. Proceed with caution."
  }
}
```

The `permissionDecision` field takes one of four values. `"allow"` skips the permission prompt, with some exceptions such as reads from network paths. `"deny"` prevents the tool call. `"ask"` prompts the user to confirm. `"defer"` ends the turn so that the tool can be resumed later, and it requires non-interactive mode with the `-p` flag.

The audience for `permissionDecisionReason` depends on the value beside it. Claude is shown the reason for a `"deny"`. For an `"ask"`, the reason can appear to the user in the permission prompt, and when Claude Code denies the call in a `-p` run where no one can answer that prompt, Claude reads the reason instead. With `"allow"` or `"defer"`, the text goes only to the debug log. In the example above, "My reason here" therefore reaches neither Claude nor the prompt, while the `additionalContext` string is added to Claude's context alongside the tool result.

Several hooks can respond to the same call with different decisions. Claude Code ranks them `deny` > `defer` > `ask` > `allow`, so an `"allow"` loses to any of the other three, and a single `"deny"` overrides everything else.